Whether a usage or spend figure is good or bad for your organization is a verdict that Claude won't give in analytics chat, the Enterprise plan feature for usage questions. What the text under each inline chart does tell you is which way the number moved and by how much. For a point of reference, request a comparison with an earlier period, such as "now compare that to last month."